Coaches using a chess analysis app asked to see how the agent arrived at each recommendation, so the developer began saving every `agent.thinking` event to a table. The rows contain no explanation.

That is how the event works in Claude Managed Agents (beta). `agent.thinking` signals that the agent is making forward progress through extended thinking. It is a progress signal only and does not carry the thinking content. It suits an "analyzing your game" indicator, not a record of reasoning.

What the coaches can read comes in `agent.message`, which holds the agent's response content blocks. A third event is worth logging during long reviews of many games: `agent.thread_context_compacted` reports that the conversation history was compacted to fit the context window.